**Q: Which tools does Moody's Credit MCP expose, and how many are there?**

The Claude marketplace listing for Moody's Credit MCP shows 15 tools. Grouped by the first word of their names, they are:

- One find tool: `findEntity`
- Four search tools: `searchAllDocuments`, `searchEntityDocuments`, `searchEntityEarningsCall` and `searchNews`
- Ten get tools: `getEntityPeers`, `getEntityCreditOpinionSummary`, `getEntityCreditUpgradeDowngradeFactors`, `getEntitySectorOutlook`, `getEntityCountryProfile`, `getEntityRatings`, `getEntityCreditOpinionOutlook`, `getEntitySwot`, `getEntityEsg` and `getEntityScorecard`

Every get tool begins with `getEntity`. Two of them carry "CreditOpinion" in the name: `getEntityCreditOpinionSummary` and `getEntityCreditOpinionOutlook`. Of the search tools, only `searchAllDocuments` and `searchNews` lack the word "Entity."